Claude Sonnet 4.6 and Claude Opus 4.6 sit at the boundary between budgeted and adaptive thinking. A fixed token budget for thinking has not been removed from these two models, but it is deprecated, and new Java code for the Claude API should not be built on it. The deprecated form is `ThinkingConfigEnabled.builder().budgetTokens(N)`. The form to choose is `ThinkingConfigAdaptive`, passed as `.thinking(ThinkingConfigAdaptive.builder().build())`, which leaves the timing and amount of thinking to the model.